**Client assertion versus federation JWT**

The client assertion and the federation JWT serve separate purposes in Linked billing (beta, Claude API). The client assertion authenticates requests to `auth.claude.com`. The federation JWT belongs to the federation settings of the operator service account, the developer's identity for customer-billed requests. They usually need different audiences, so each is kept in its own file:

| JWT | Variable naming its file |
| --- | --- |
| Client assertion | `CLIENT_ASSERTION_FILE` |
| Federation JWT | `ANTHROPIC_IDENTITY_TOKEN_FILE` |